A return to the old certificate authority (CA) on a Claude Enterprise MCP tunnel can add an entry to the list of expected CAs in a tunnel check. If a proxy might still serve a certificate from the new CA, add the new CA's fingerprint to the list. Proxies on added hosts are part of that question. The Owner then compares the completed list with **Certificates** on the tunnel's page.